**Team and Enterprise plans in the unified Claude beta: a comparison**

Anthropic announced on October 8, 2026 that admins on two plans, Team and Enterprise, could opt in to the public beta of unified Claude. In unified Claude, chat and Cowork form one place to work, which removes the choice between them that members used to make before starting. The plans share most of the beta's terms, with one additional control on Enterprise.

| | Team | Enterprise |
|---|---|---|
| Opt-in to the public beta | Yes | Yes |
| Default state | Off | Off |
| Who turns it on | Owner or Primary Owner | Owner or Primary Owner |
| Organization-wide setting | Organization settings > Capabilities | Organization settings > Capabilities |
| Platforms | Web, desktop, mobile | Web, desktop, mobile |

On either plan, nothing changes until an Owner or Primary Owner acts, since unified Claude starts switched off. The setting to enable is called "Chat and Cowork unified (beta)", and turning it on under Capabilities covers the entire organization.

The additional control concerns roles. An Enterprise organization can also set access to the beta for its custom roles, using Organization settings > Roles. An Enterprise admin therefore has two pages to know, Capabilities for the organization-wide switch and Roles for custom-role access.

Plan type was not the only condition at launch. Organizations using HIPAA, customer-managed encryption keys (CMEK) or zero data retention (ZDR) could not yet join the beta when it was announced.